A trial on 3–5 documents comes before any full batch in Anthropic's corporate-legal tabular review, so the column schema can be adjusted and confirmed a second time. That trial uses a typed schema that Claude has already built, saved as `.review-schema.yaml` and shown to the user for approval, after first settling the document set, the columns and the output destination. This sequence of confirm, build, sample and re-confirm is laid out in the `tabular-review` skill of the `corporate-legal` plugin in `anthropics/claude-for-legal`.